**Changing the advisor model: how much of `multiagent` do I resend?**

*Managed Agents. Swapping my advisor's model. Whole block or just the advisor part?*

That depends on the block's type, so retrieve the agent first and look at its `multiagent` block. The advisor is the second model that a Claude Managed Agents (beta) agent consults, and its setting is changed through that block.

- **Type `multiagent_20261001`:** send the block's `type` and its `advisor` setting, and nothing else. The agent retains the other settings in the block.
- **Type `coordinator`:** send the entire block exactly as you retrieved it, with the advisor's new model swapped in. Any setting you omit goes to its default.

A partial block is therefore safe for the first type, but on a `coordinator` block it resets whatever you didn't include.